# Troubleshooting: infrastructure that depended on the MCP session ID

These entries cover deployments adopting the Model Context Protocol (MCP) version that follows SEP-2567 (created 2026-03-11, Final), in which sessions and the `Mcp-Session-Id` header are gone. An explicit state handle, mentioned below, is a server-minted ID passed in tool arguments.

**The gateway has nothing to route on.**
*Cause:* it pinned clients to replicas by `Mcp-Session-Id`, which it needed only because the upstream was stateful.
*Fix:* make the upstream stateless or migrate it to handles, then remove stickiness altogether. Each call carries its own state key, so any replica can load the state from shared storage.

**An HTTP-to-stdio bridge cannot match requests to subprocesses.**
*Cause:* it spawns one subprocess per session. This is the residual case where a correlation key is still required.
*Fix:* route by authenticated principal, or use a cookie or a header that the gateway issues. The SEP leaves this to the transport layer and prescribes no mechanism.

**Traces, logs or rate-limit buckets have lost their grouping key.**
*Cause:* they were tagged with the session ID.
*Fix:* scope them by the authenticated principal, meaning the bearer token subject or API key, or by a request-level correlation ID. Session tagging was inconsistent before the change too: per-tool-call clients scattered events into separate buckets, and non-resuming clients broke the thread whenever they restarted.

**The OAuth callback cannot find its PKCE verifier.**
*Cause:* verifiers were stored under the session ID, which the server sent through the OAuth `state` parameter. The browser callback is not an MCP request and never carried the header.
*Fix:* place a server-generated nonce in `state` instead. Session-to-user pinning maps become unnecessary once each request is authenticated independently. The edit is mostly mechanical, but have it reviewed, because it changes auth code.